The `screenshots/` directory collects the evidence from both kinds of generated-app tests in Anthropic's archived Long-Horizon Coding Agent Demo, where the agent writes tests for the app it builds. Screenshots and console logs come from the frontend tests, which are run through `playwright-test.cjs`. Files ending in `-result.txt` and `-console.txt` come from the backend tests, whose runner shells out to `curl` and `aws` CLI commands and is named `backend-verify.cjs`.